Two recruiters were debating a candidate shortlist in a Slack thread. One of them mentioned `@Claude` once to summarize the interview notes. Afterward, Claude kept chiming in on remarks they meant for each other, and they began moving their chat into DMs to get some quiet.

That is how Claude Tag (Claude in Slack) treats threads. After it has been mentioned in a thread, it follows the entire conversation there and may answer messages that were never addressed to it.

The recruiters can stay where they are. One of them replies in the thread with an instruction such as:

```
only respond when I @-mention you
```

Claude follows that instruction for the rest of the thread. Unprompted replies to top-level channel messages are a separate matter, controlled by the channel's **How Claude participates** setting.